**I'm new to in-house litigation and just installed the litigation-legal plugin from Anthropic's claude-for-legal repository. Which skills carry a matter from the day it opens until it's done?**

Five skills cover that lifecycle in the Litigation Counsel Plugin. You start with **matter-intake**, which asks a uniform set of intake questions and writes the matter file along with a row in the portfolio log, `_log.yaml`. While the matter is live, **matter-update** appends structured events and updates the log's `last_updated` field. **matter-briefing** gives a deep read of one matter from its file and history, and **portfolio-status** rolls up risk, deadlines and staleness across the whole log. At the end, **matter-close** archives the matter and captures its outcome. Closed matters are retained, not deleted.